A background job that nobody could ever attach to, created without any warning, was the result on Claude Code versions before v2.1.198 when `--bg` was passed alongside `-p` or `--print`. Starting with v2.1.198, Claude Code reports the problem in a line that opens with `--bg and --print conflict`. The line explains that `--print` never starts the interactive session `claude agents` attaches to, and it suggests dropping `--print`.